To avoid underpayment penalties, a taxpayer's estimated payments need to total at least the smaller of 90% of the current year's tax liability or 100% of the prior year's. The prior-year test rises to 110% when prior-year adjusted gross income (AGI) was above USD 150,000. This threshold is called the safe harbor rule, and it is stated this way in the 2025 tax year reference used by tax-season-organizer, a skill in Anthropic's small-business plugin, which says its numbers should be verified before use for another year.